**A timeline of Claude Mythos 5: four dates and what each one means**

**January 2026: the knowledge boundary.** Two cutoffs fall in this month for Claude Mythos 5. One is the training data cutoff. The other is the reliable knowledge cutoff, which marks the date through which a model's knowledge is most extensive and reliable. A developer asking Claude Mythos 5 about a vulnerability disclosed in spring 2026 is asking about a period after both cutoffs.

**June 9, 2026: release.** Claude Mythos 5 was released on this day, described as the most capable model for cybersecurity and biology research, with verification required for access. It is the same model as Claude Fable 5 and shares its specifications and pricing. The Mythos version is the one offered to verified organizations for defensive cybersecurity work.

**June and October 2026: other models' cutoffs.** These months belong to other Claude models, and they show where Claude Mythos 5 stands. The reliable knowledge cutoff is Jun 2026 for Claude Fable 5.2 and Claude Haiku 5.5, and Oct 2026 for Claude Opus 5.6 and Claude Sonnet 5.6. All four are later than the Jan 2026 cutoff of Claude Mythos 5.

**June 9, 2027: the earliest retirement.** Retirement will come no sooner than this date, exactly a year after release. The wording sets a lower bound and does not announce a shutdown day.

Being active and being current are different things. Claude Mythos 5 has the lifecycle status "Active (verification required)", so verified organizations can still use it. The current Mythos model, however, is Claude Mythos 5.2. Anthropic publishes a migration guide that covers what changes between Claude Mythos 5 and Claude Mythos 5.2.